The citation check in the flashcards skill of Anthropic's law-student plugin applies to cards generated from model knowledge instead of a source the student pasted. It warns that the rule and any case or statute cited on the back of such a card were generated by an AI model and have not been verified. Before memorizing, the student should confirm the card against an outline, a casebook or a research tool such as Westlaw or CourtListener. The stated reason: "A wrong card drilled to mastery is worse than no card."